A custom tool in Claude Managed Agents (beta) is a tool that your application runs, and it is the option to register when vault credentials don't fit. The agent emits an allowed `agent.custom_tool_use` event. Your orchestrator, which already holds the credential, executes the call and returns a `user.custom_tool_result` event over the same authenticated event stream. No public endpoint is exposed, and the sandbox never sees the secret.